Luis is bringing Claude into Slack for his architecture firm. He pastes the pairing code from `@Claude connect` into the Claude Tag setup page, and the console rejects it, saying the workspace is already connected to a different organization. He doesn't remember anyone connecting it.

A Slack workspace can pair with only one Claude organization at a time, and this one is already paired somewhere else. In companies with more than one Claude organization, the existing pairing is often in a test or trial org, so Luis should check the firm's other organizations to find it.

An Owner in that organization has to disconnect the workspace before Luis redeems a fresh code. Disconnecting permanently deletes the workspace's Claude data, including its memory, channel configurations, sessions, and the routines set up in its channels.